**Worked Example: Finding a Budget PDF in Slack**

Suppose a user wants a budget document that was shared in Slack as a PDF sometime after January 1, 2025. The slack-search skill, from the partner-built Slack plugin in anthropics/knowledge-work-plugins, gives a query for this kind of request:

```
content_types="files" type:pdfs budget after:2025-01-01
```

Each piece does one job. The `content_types="files"` parameter makes this a search for files. The type filter `type:pdfs` limits it to PDF files; the alternatives are `type:images`, `type:documents`, `type:spreadsheets` and `type:canvases`, the last being Slack Canvases. The word `budget` is the keyword, and `after:2025-01-01` is a date filter in the `after:YYYY-MM-DD` form. Its relatives are `before:YYYY-MM-DD`, `on:YYYY-MM-DD` and `during:month`, written for example as `during:january`.

Nothing joins the pieces except spaces, which act as an implicit AND. The skill warns that the Boolean operators `AND`, `OR` and `NOT` are not supported and that parentheses do not group terms. Exclusion is written with `-`.

Next, the user asks what a particular colleague wrote about the budget. That is a message search with a user filter:

```
budget from:<@U123456>
```

The ID is a placeholder for the colleague's real user ID. With the colleague's Slack username at hand, `from:username` does the same job. Had the user asked about budget messages sent directly to them, the skill's filter for that is `to:me`.